**A teammate revoked Anthropic's access to our key. Is the workspace data lost for good?**

**Answer:** No, provided the key still exists. With a customer-managed key (CMEK), Anthropic encrypts your Claude Platform data under a key kept in your own key management service. Once a revoked or disabled key stops working, Anthropic can't decrypt what it protects, and that lasts until you re-enable the key or restore Anthropic's access to it. Revoking or disabling doesn't delete data, and it doesn't undo reads that already happened. A small set of records stays outside your key.

Deletion is the step with no way back: you can't undo deleting your key, so don't delete it while you sort this out. CMEK is offered through Enterprise Frontier Safeguards, which is in beta, or Enterprise Data Controls.